**Worked example: rewriting a Python Claude API script in TypeScript**

A batch script that summarizes support tickets is moving from the Anthropic Python SDK to the TypeScript SDK. Its original handler is:

```python
try:
    msg = client.messages.create(...)
except anthropic.NotFoundError as e:       # 404, such as a bad model ID
    ...
except anthropic.RateLimitError as e:      # 429, back off and retry
    ...
except anthropic.APIStatusError as e:      # other non-2xx responses
    print(e.status_code, e.message)
except anthropic.APIConnectionError as e:  # no response was received
    ...
```

*Step 1: carry over the names.* Both SDKs use `BadRequestError` (400), `AuthenticationError` (401), `PermissionDeniedError` (403), `NotFoundError` (404), `UnprocessableEntityError` (422), `RateLimitError` (429), `InternalServerError` (>=500) and `APIConnectionError` (network). Only the prefix changes, from `anthropic.` to `Anthropic.`.

*Step 2: replace the broad class.* Of the two SDKs, only Python has `APIStatusError`. `APIError` is a base class in both, so the TypeScript version uses it.

*Step 3: swap the last two branches.* In Python the network class is a sibling of the broad clause's class, so it can come last. In TypeScript, `APIConnectionError` is a subclass of `APIError` and has to be tested before it.

```typescript
try {
  // Claude API request
} catch (e) {
  if (e instanceof Anthropic.NotFoundError) {
    // 404
  } else if (e instanceof Anthropic.RateLimitError) {
    // 429
  } else if (e instanceof Anthropic.APIConnectionError) {
    // network failure
  } else if (e instanceof Anthropic.APIError) {
    // any other API error
  }
}
```

A line-by-line translation would have left the network test after `APIError`, where it could never match.